Every failed role change in Henrik's nightly job is logged as a bare status number. The on-call engineer at his analytics company sees "400" or "403" in the morning and has nothing more specific to search for.

The job uses Update Workspace Member, a beta organization endpoint of the Claude API, and this endpoint places its specific error codes in the response body at `error.details.error_code`. Two codes are listed for it: `workspace_member_limit_exceeded` with HTTP status 400 and `sandbox_egress_restricted` with HTTP status 403. Henrik changes the job to parse the JSON body and log that field next to the status. He also keeps a fallback branch, because Update Workspace Member can return the general HTTP errors that any Claude API method can return, in addition to those two codes.